For a prior authorization request to earn an APPROVE recommendation by default from Anthropic's Prior Authorization Review Skill, every required criterion must be MET. Meeting only some of them is not enough. The reasoning is that clinical evidence then supports medical necessity. This is the sole approving condition in the decision table for Lenient Mode, the default policy written in `references/rubric.md` of the prior-auth skill in the anthropics/healthcare GitHub repository. The payer organization, not the skill, remains responsible for the final authorization decision.